**When item zero of the response isn't the answer**

A response from the Claude Messages API may list a `thinking` block ahead of the written reply, so selecting by position can land on the wrong item in `content`. Selecting by type avoids the problem. This Python request finds the first block whose type is `text`, wherever it sits:

```python
import anthropic

message = anthropic.Anthropic().messages.create(
    model="claude-opus-5-6",
    max_tokens=1024,
    messages=[{"role": "user", "content": "Hello, Claude"}],
)
answer = next(block.text for block in message.content if block.type == "text")
```